**Q: How does the Claude Security plugin decide what form a gate takes? Does it build some feature-flag layer?**

It is told to resist custom frameworks. Stage 1 (Default Attack Surface Reduction) of the plugin's attack-surface-analysis skill designs gates, changes that make unused default-reachable code harder or impossible to reach, in two ways. Where the bug is ordering, Claude fixes the ordering itself: the code checks whether the input type is enabled by configuration before any parsing or verification. Otherwise Claude uses the platform's smallest native always-on mechanisms: an existing option, a new option that defaults to off where the component has none, a build flag, or a server rule. The stated reason is that "the smaller the gate, the easier it is to review and adopt."